Compared with Claude Fable 5 and Claude Mythos 5, the 5.1 versions of those models differ in a single rate. Cache reads, meaning reads of a prompt prefix from the prompt cache, cost $0.25 per million tokens (MTok) on Claude Fable 5.1 and Claude Mythos 5.1, against $1 on the version 5 models. All four models charge $10 for base input, $50 for output, $12.50 for 5-minute cache writes and $20 for 1-hour cache writes per MTok. The two Mythos models have limited availability.